Every night, a library-catalog vendor runs its own quality check on book blurbs written for one member library. The vendor covers this cost, and its script uses the ordinary Python SDK call. The developer wonders whether the script must move to the beta client now that the library pays for its other usage from its own Claude organization.

It doesn't have to. In Linked billing (Claude Platform OAuth, in beta), a request without `billing_policy` is paid by the operator, meaning the vendor, and the `user-profiles-billing-2026-10-01` beta header is optional for it. Passing the library's user profile ID keeps the call in that profile's usage:

```python
import anthropic

client = anthropic.Anthropic()

message = client.messages.create(
    model="claude-opus-5-6",
    max_tokens=1024,
    messages=[{"role": "user", "content": "Hello, Claude"}],
    user_profile_id="uprof_01HV9Z",
)
```

If Anthropic has limited the vendor's organization to billing customers, this call is refused with `linked_billing_required`.